`./scripts/lint` is the lint script of the anthropics/anthropic-sdk-java repository, and it runs two tools: ktfmt and detekt. It appears among the commands for iterating on a rule in `anthropic-java-detekt-rules`, the module of custom detekt rules for the Java SDK house style, alongside the unit test task and the baseline script.

```bash
./scripts/lint   # ktfmt + detekt
```